No inbound connection from Anthropic is part of Claude Code self-hosting, the Team and Enterprise public beta that runs cloud sessions on your infrastructure. Because sessions execute within your network, they reach internal services, and an internal git host, from the inside. Polling the queue for sessions, streaming session events, and model inference in the default configuration all leave your network as outbound HTTPS. Their destination is `api.anthropic.com`, and the network requirements name a short list of additional hosts that sessions can reach.